**Finding out how to advance, and who decides, in MCP**

Two questions that come up for Model Context Protocol (MCP) contributors have answers in two different places. A contributor who asks who makes which decision in the project should read the Governance document. One who asks how to grow into more responsibility, such as the Member role that allows opening pull requests on the specification repository, should turn to the Contributor Ladder.